Activity Feed access and transparency log access are the same grant in the Compliance API. The Access Transparency transparency log (beta) accepts the Compliance Access Key and `read:compliance_activities` scope that you use for the feed, with no additional permission in front of it. Any key able to read an organization's Activity Feed, whether it belongs to that organization or to its parent, can read the entire log. That includes the event fields stored in entry bundles, which are the batches of serialized events (leaves) that the log serves.